`catalysts` is a slash command in the equity-research vertical plugin of anthropics/financial-services, Anthropic's GitHub repository of reference agents, skills and data connectors for financial-services workflows. Its definition lives in `plugins/vertical-plugins/equity-research/commands/catalysts.md`. The front matter at the top of that file states the command's purpose in a single line:

```yaml
description: View or update the catalyst calendar
```

The description names two actions, viewing the catalyst calendar and updating it, and the one command serves both.